**Confirming a path pattern fix on a Claude Tag domain entry**

*I corrected a typo in a path pattern on a Bundle's domain entry and want to confirm it stuck. I was going to check the Activity Feed.*

The feed can't confirm the wording, so read the domain entry itself. That read gives you the current text of its path patterns. A change to a domain entry records `ccr_agent_proxy_rule_updated` while the Compliance API is on, but no rule event holds path pattern text. The event carries `path_pattern_count`, the number of patterns, and fixing a typo leaves that number alone. Comparing it with the previous event for the same `rule_id` therefore shows nothing about your fix.

Reading the entry adds no event, since the feed ignores `GET` requests. The Claude Tag API is in beta for Claude Enterprise organizations only.